"Good financial advice depends on knowing what's going on in a client's life, not just what's in their accounts," reads a statement on Anthropic's page for Claude for Financial Advisors. Its author said that joining previously fragmented data and personal client context gives Claude's tasks and analysis a fuller understanding of the client, and leaves enterprise firms freer to shape AI workflows around their advisors' ways of working. He was describing the expanded Claude and Zocks collaboration, and he is Zocks CEO and Co-founder Mark Gilbert.